**What happens in the Zoom plugin's RTMS bot if the signaling handshake never gets an answer, or the socket dies halfway through?**

Each of those cases ends the attempt with a rejected promise. In the Zoom plugin's RTMS (Real-Time Media Streams) bot example, `connectSignalingSocket` starts a timer when it creates the WebSocket. If no handshake response comes within `config.connection_timeout_ms`, it closes the socket and rejects:

```javascript
const timeoutId = setTimeout(() => {
    ws.close();
    reject(new Error('Signaling connection timeout'));
}, config.connection_timeout_ms);
```

Two WebSocket events also end the attempt. An `error` event clears the timer and rejects with that error. A `close` event clears the timer and rejects with `Connection closed: ${code} ${reason}`, so the close code and reason appear in the message.